**Q: My understanding is that the claude-for-legal deposition-prep skill decides what kind of witness it's dealing with before it drafts any questions. Is that right?**

Yes. The deposition-prep skill, part of the litigation-legal plugin in Anthropic's claude-for-legal repository, instructs Claude to identify the witness's "posture" before writing a single question. This is Step 1a of its workflow. Posture is one of four categories: adverse or hostile, friendly (your own witness), neutral third-party, or corporate representative under 30(b)(6) or a state equivalent.

The skill branches this early because prep structure differs by posture. The form of the questions, the approach to documents and the use of impeachment material all depend on which category the witness falls into.